The `status` of a feature in `programs.efs.features`, within a Claude API user profile, is `active` when Anthropic has approved the entity the profile represents to use that Enterprise Frontier Safeguards feature. In every other case it is `inactive`. An `active` value records approval only: setting the feature up or switching it on is a separate step. Read it by retrieving the profile, because lists show `efs` as `null`; the `user-profiles-2026-09-04` and earlier beta headers omit `programs`.